**After my code loads a URL for Claude's `navigate` call, how do I report which tab is open?**

Include a `browser_state` content block in the `tool_result`, next to a text block. In the Claude API's browser use tool (`browser_toolset_20260801`), `navigate` is a member tool, and its result reports the tab that it loaded in this form:

```json
{
  "type": "tool_result",
  "tool_use_id": "toolu_01NRLabsLyVHZPKxbKvkfSMn",
  "toolset_name": "browser",
  "content": [
    { "type": "text", "text": "Navigated to https://example.com/docs" },
    {
      "type": "browser_state",
      "tabs": [
        {
          "tab_id": "tab-1",
          "title": "Documentation",
          "url": "https://example.com/docs",
          "active": true
        }
      ]
    }
  ]
}
```

The `tabs` entry shown gives the tab's ID, title, URL, and active flag. Your application builds this result, because it runs the browser.